Hours spent nudging coordinates in a hand-written layout script have left a piano-tuning service's developer with a billing form that still looks crooked. One request that returns a usable template would be enough.

Claude Platform's pre-built PDF Agent Skill generates PDF documents. With `client` as the Python SDK client, the complete Messages API request is:

```python
response = client.messages.create(
    model="claude-opus-5-6",
    max_tokens=16000,
    container={
        "skills": [{"type": "anthropic", "skill_id": "pdf", "version": "latest"}]
    },
    messages=[{"role": "user", "content": "Generate a PDF invoice template"}],
    tools=[{"type": "code_execution_20260521", "name": "code_execution"}],
)
```

The `container.skills` entry selects the most recently published version of the Anthropic-managed `pdf` Skill. The `tools` entry enables code execution, which Skills require, and the model must support that tool. The PDF is saved in the code execution container, so the developer reads its file ID from `response` and downloads it with the Files API.